Count the pieces in the job before adding more agents to it. A Claude Managed Agents task such as comparing claims across many sources, going through hundreds of documents, or applying an identical step to item after item splits naturally among agents. A simple task does not, and an agent that must stay cheap to run is a poor candidate too, because all agents in a run spend tokens and the session then needs a budget. The multi-agent feature that this decision governs is dynamic workflows.